**Does attaching a PDF actually use up space, or does Claude just look things up in it?**

It uses space. Any document or search result that you send to Claude goes into Claude's context window, which holds the material of the request and has a limit. That space is counted in tokens, and a long PDF takes up many of them. Search results are placed in the same window, so they count too.

For an app that passes along several reports plus a batch of search results, all of it has to fit inside the one context window. The Claude Academy course on giving Claude the right context teaches how to know what files and search results cost in tokens and how to fit them.